Backoff strategies, request queuing patterns and circuit breaker implementations are ways for a client to cope with an API's rate limits, and the appropriate version of each depends on that API's requirements. To get suggestions fitted to a particular API, a developer can have its specification analyzed by an AI tool. Anthropic's article "How to integrate APIs seamlessly," dated October 27, 2025, says AI tools like Claude do this analysis.